A corporate trainer leaves rough reminders on her onboarding slides, such as "swap this photo later," and sends only two threads to Claude. She is surprised when Claude mentions the photo reminder as well. This is how comments work for Design and Slides in Claude Desktop on third-party (3P), where users can comment on designs and decks and send a comment to Claude with **Send to Claude** or `@claude`.

In Claude Desktop 19.56994.0 or later, when Claude reads the comments on a design or a deck, it also sees the comments that the user didn't send to it. Before that release, Claude sees only the comment threads sent to Claude.

On a current version, she should treat every comment on the deck as visible to Claude whenever it reads the comments. A colleague on an earlier version has to send each thread that Claude should see.